**Q: By default every EFS customer in our project shares our bucket and key. Is there any way to point a single customer at storage that they control?**

There is. With Enterprise Frontier Safeguards (EFS, in beta) on Claude Models on Google Cloud (Google managed), you can set an end customer's own key and bucket on their user profile through the data controls API, which is also in beta. Ask your Anthropic account team for the full steps first.

Once this is in place, that customer's Safety Cases, raised when automated review finds possible misuse, go to their bucket. Conditions apply: the customer must prove ownership of the Google Cloud project holding the key or bucket, Anthropic must approve them, and their requests can't come from the project where you saved your bucket.